Hikers on weak signal get a "light mode" in a trail-guide app built on Claude Haiku 5.5: uploads leave out the oldest reasoning. Once the connection improves, the app sends the full history to the Claude API again, and the reasoning from the light-mode stretch is rejected.

Haiku 5.5 has preserved thinking, where each `thinking` block's `signature` records the conversation as it was sent when the block was produced. Dropping a contiguous run from the front is accepted. Restoring it is the mistake: putting a removed block back invalidates the thinking produced while it was gone.

Removal therefore has to be one-way. When light mode omits a block, the app should record that with the stored conversation and keep omitting the block on every later request, whatever the signal strength.